**Surely adding a tool isn't editing the conversation?**

*I'm not touching any messages, just putting a file reader into `tools` on turn 20 so `CLAUDE.md` can arrive as a tool result.*

Claude's preserved-thinking check, which verifies that what preceded a `thinking` block is unchanged, counts that as an edit. The way around it is the beta `mid-conversation-tool-changes-2026-07-01`: append the reader to `tools` with `defer_loading: true`, then announce it in a `tool_addition` block. This works only if `tools` already has at least one tool that isn't deferred. If there's none, add the reader as a regular tool and, in that same request, move the file's text and delete all earlier `thinking` and `redacted_thinking` blocks, once, between tool rounds, as a recorded strip.